A university's security office already searches its logs in Elastic. Now that staff have Claude, the analyst on duty, Helen, keeps a separate note of Claude-related questions she cannot answer from her usual screen.

Elastic's Claude Compliance API integration collects Claude audit and usage activity. Teams use it to detect security risks, support compliance requirements and investigate AI-related incidents. The point of Compliance API integrations is that a team monitors Claude activity within the tools it already uses, which for Helen means Elastic.

Access to the Compliance API comes with Claude Enterprise plans and is also available to Claude Platform customers, who contact their Anthropic sales team. On Claude Enterprise, the Primary Owner enables it from Organization settings > API, and a key is made with "+Create key" under Keys. The Elastic setup guide explains the remaining steps.